Deploy jobs that run on GitHub Actions can act as a Claude Platform service account through a federation rule, and that rule refers to a federation issuer, the organization's registration of the OIDC provider. For GitHub Actions, the registration pairs the URL `https://token.actions.githubusercontent.com` with discovery of signing keys. With an `org:admin` token, Python code makes it by calling `client.organization.federation.issuers.create`, and can then read `id`, `name`, and `issuer_url` from the result.

```python
client = anthropic.Anthropic()

gha = client.organization.federation.issuers.create(
    name="github-actions",
    issuer_url="https://token.actions.githubusercontent.com",
    jwks={"type": "discovery"},
)

print(gha.id, gha.name, gha.issuer_url)
```